**Finding out why a Claude Code install isn't updating**

When Claude Code was installed globally through npm and is unable to auto-update, the user sees a notice about it, shown one time. This notice was introduced in release 2.1.153. The fixes for the problem are listed by the `/doctor` slash command. To check how the most recent update attempt turned out, the same release put that result in the output of `claude doctor`.